A developer building an automated grader for programming assignments needs two things going at once: one task that executes tests for the agent, and one that follows the conversation. The test task should end when the conversation does.

With Claude Managed Agents and the Anthropic Python SDK, the session tool runner executes allowed custom tool calls as a background task in an `asyncio.TaskGroup`, which needs Python 3.11+. `follow_session` is the developer's own async event loop, which sends the `user.message` and reconnects until the turn is over.

```python
import asyncio

from anthropic import AsyncAnthropic, beta_async_tool

@beta_async_tool
async def run_tests(test_path: str) -> str:
    return "All 42 tests passed."

async def main() -> None:
    client = AsyncAnthropic()
    runner = client.beta.sessions.events.tool_runner(session.id, tools=[run_tests], max_idle=None)
    async with asyncio.TaskGroup() as group:
        running = group.create_task(runner.until_done())
        await follow_session(client)
        running.cancel()

asyncio.run(main())
```

Once `follow_session` returns, `running.cancel()` stops the runner.